The **Authentication events** tab, on the Workload identity page of the Claude Console, shows a workload's token exchanges. It is one of two checks for a file-based Workload Identity Federation setup with Idira Secure Workload Access (SWA), where spiffe-helper writes the JWT-SVID identity token to a file that the SDK reads. The setup works when the tab shows a successful exchange and Claude replies to a test request sent from where the workload runs.